**Q: What exactly does the DMCA make you say about good faith in a takedown notice?**

The requirement is in §512(c)(3)(A)(v). As quoted by the takedown skill in the ip-legal plugin of Anthropic's claude-for-legal repository, a notice needs "a statement that the complaining party has a good faith belief that use of the material in the manner complained of is not authorized by the copyright owner, its agent, or the law." The complaining party is the sender of the notice. The skill devotes Step 4 of its send mode to this element and has the sender form the belief on the record before the notice is drafted.